Error tool results carry MCP failures back to the model in Claude Managed Agents (beta). A self-hosted sandbox worker that wraps an MCP server as custom tools posts one whenever the server reports a tool error, and the model can react to it. A second trigger exists: MCP content that has no tool result equivalent also surfaces as an error. Audio blocks and resource links are two examples of such content.